**An event loop that never needed approvals until now**

A client may have worked on the Claude API without approving a single built-in tool call, since those calls don't wait by default there. Pointed at the Amazon Bedrock beta of Claude Managed Agents, the same program can meet a session that is held on a tool call. Two actions release it: interrupting the session, or answering the pending call, with one answer per request and no batching. The thing being answered is the confirmation request, and handling it is mandatory for a Bedrock client.